Every Monday, Priya clicks through the admin screens of her transportation department's Claude for Government organization, just to confirm that nothing in the setup has come undone. She would like a signal that tells her when a look is actually needed.

The organization admin portal already gives one. When a required step on the **Readiness** page is unfinished, the **Settings** menu shows a notification dot. The Readiness page is the checklist of what the organization still needs before members can use Claude, and the normal rhythm for an organization owner has two parts. Priya works through the page once, when the organization is first set up. After that, she returns whenever the dot appears on **Settings**, opening **Settings > Readiness** to see which required step is unfinished and who can clear it.